A programming instructor projects his terminal onto a washed-out classroom screen. The colored keywords in Claude Code's output are hard to read from the back row, and he would rather show code without the language coloring.

Claude Code has an environment variable for this. Setting `CLAUDE_CODE_SYNTAX_HIGHLIGHT` to `false` turns off syntax highlighting in diffs, code blocks, and file previews. For a single lesson, he sets it in the shell before launching, where it lasts for that terminal session:

```bash
export CLAUDE_CODE_SYNTAX_HIGHLIGHT=false
claude
```

The installed version decides how far the variable reaches. Before v2.1.339 it covers diffs only, so on an older classroom laptop it would have no effect on code blocks or file previews. From v2.1.339 on, all three are covered.